**My dashboard can't keep a connection open to a Claude Managed Agents session. Is streaming the only way to see how an outcome was graded?**

No, there are two routes. An outcome in Managed Agents (beta) is a goal plus a rubric that a separate grader scores after each iteration. A client that holds a connection can watch the session event stream for `span.outcome_evaluation_end`, which arrives each time the grader finishes an iteration and carries a `result`.

A client that can't stay connected polls instead: retrieve the session and read its `outcome_evaluations` field, whose entries give each `outcome_id` with its `result`. Polling suits your dashboard. On the stream route, remember that a `needs_revision` result means the agent starts another iteration, so that event doesn't always mark the end.